**Signing in when API keys are not allowed**

Organizations that don't allow API keys can still sign in to Claude Code through the Anthropic Console, because a keyless route sits next to creating an API key. After running `/login` and choosing Anthropic Console, the user picks the recommended option, "Sign in with your Console account". Claude Code 2.1.243 introduced this sign-in.